**`client.beta.organization.users.list()` (Claude Admin API, Python)**

`users.list()` enumerates the members of an Anthropic organization. It returns an iterator, and each user it yields has an `id`, an `email` and a `role`.

```python
for user in client.beta.organization.users.list(limit=10):
    print(f"{user.id}: {user.email} ({user.role})")
```

The iterator fetches further pages automatically. As a result, `limit` is the page size and not a cap on the total: the loop above reads ten members per page and continues until the list ends. The method ships in Python SDK releases from August 26, 2026 on.